Before moving a home-renovation planner from `claude-fable-5` to `claude-fable-5-1`, its developer drafts a script to delete the old model's reasoning from every saved project chat, assuming the newer model will reject it.

The script can be thrown away. On the Claude API, Claude Fable 5.1 reads `thinking` blocks (the reasoning stored in assistant turns) produced by Claude Fable 5, Claude Opus 5 and other earlier models. The developer changes the `model` field and sends the same `messages`. The older blocks are kept and fed to Claude Fable 5.1, so the earlier reasoning about budgets and materials is still used.

The kept blocks count as input tokens. The response confirms that nothing was left out, because `input_transformations` is `[]`. This upgrade works the same way on every platform that offers both models.